**The effective ceiling for a connector tool on Claude Enterprise plans**

Enterprise organizations can use custom roles to limit which connectors, such as Slack or Google Drive, and which tools on those connectors a member can use. These permissions apply only to members whose role is set to "Custom." Two administrative inputs decide how freely such a member may use a tool. One is the organization-wide tool policy, set per tool under Organization settings > Connectors. The other is the role grant, and when a member holds several custom roles, the highest grant among them counts. Claude compares the two inputs and keeps the stricter one. That result is the member's effective ceiling, which limits the choices in their personal approval menu.

| Organization-wide policy | Highest role grant | Effective ceiling | Personal options |
|---|---|---|---|
| Always allow | Always allow | Always allow | Always allow, Needs approval, Blocked, and Always ask if available |
| Always allow | Always ask | Always ask | Needs approval, Blocked |
| Always ask | Always allow | Always ask | Needs approval, Blocked |
| Always allow | Blocked | Blocked | Tool grayed out |
| Always ask | Blocked | Blocked | Tool grayed out |
| Blocked | Any | Blocked | Tool grayed out |

A single combination produces the full menu: both inputs must be "Always allow." The two mixed rows show that it doesn't matter which side supplies "Always ask," since the member ends up with the same two options. "Blocked" on either side grays the tool out, and a policy of "Blocked" holds whatever the roles grant.

Members can't see which input restricted them. The message reads the same whether the policy, a role grant, or both set the limit, so finding the cause means comparing the organization-wide policy with the member's role grants.